Claude Code users interested in marketing measurement and budget planning should know that a connector and a plugin from the same company can arrive by different routes. In one case in the Claude marketplace, the connector links Claude to a workspace, while the plugin for Claude Code is an optional item with its own separate distribution. That company is Lifesight, and the optional item is the Lifesight Claude Code plugin.